`/campaign-plan` is the command that triggers the campaign-plan skill in Anthropic's Marketing plugin, a skill that produces a marketing campaign brief. The skill's front matter gives this argument hint:

```
argument-hint: "<campaign objective or product>"
```

The hint tells the user to follow the command with a campaign objective or a product. Running the command is one of two triggers. The other is a request from the user to plan, design, or build a marketing campaign.